`Cannot tell whether the resource exists` is the error that stops an Anthropic Terraform provider run with `platform = "bedrock"` when the run reads or deletes a resource under either of two conditions. The first is that your AWS account doesn't have Claude Managed Agents in the region given by `aws_region`. The second is that the Amazon Bedrock project doesn't exist. In both cases the resource is kept in Terraform state.